**Q: Trying out a self-hosted Managed Agents worker on my Mac, and `mkdir /workspace` just fails. What am I doing wrong?**

Nothing is wrong with your command. The macOS root volume is read-only, so `mkdir` can't create `/workspace`. Give the Claude Managed Agents (beta) worker a working directory that you can write to, such as a `workspace` directory in your home directory. With the `ant` CLI, the `--workdir` flag sets it, and the directory must exist before the worker starts:

```bash
mkdir -p "$HOME/workspace"
ant beta:worker poll --workdir "$HOME/workspace"
```

Plan one more step if your sessions will attach memory stores. They add host requirements of their own, and a macOS host has to be prepared before you can use them.